**The `input_transformations` array**

`input_transformations` appears beside `usage` in a Claude API response when the request sends the beta header `thinking-binding-controls-2026-08-01` and the model supports thinking, as `claude-opus-5-6` does. It's empty when no thinking block was dropped and nothing invalid was let through. Each entry has a `type`, a `path`, and a `reason`:

```json
{
  "input_transformations": [
    {
      "type": "thinking_dropped",
      "path": "messages.1.content.0",
      "reason": "prefix_binding_mismatch"
    }
  ]
}
```

The `path` always gives the block's place as you sent it. The position in the 400 error "The block is bound to a different conversation" doesn't have that guarantee.